**`anthropic::platforms::bedrock_mantle`: an Amazon Bedrock client for Rust**

`anthropic::platforms::bedrock_mantle` provides a client for Amazon Bedrock in the Claude API Rust SDK. It is used after enabling the `bedrock` Cargo feature. Its `ClientBuilder::from_env()` takes a region through `.region()` and finishes with `.build()?`. This module does not cover every model: those on `bedrock-runtime` only, such as Claude Opus 5.6, require the `bedrock` module.

```bash
cargo add anthropic --features bedrock
```

```rust
let client = anthropic::platforms::bedrock_mantle::ClientBuilder::from_env()
    .region("us-east-1")
    .build()?;
```